**`ANTHROPIC_WORKSPACE_ID`: a conditional export**

`ANTHROPIC_WORKSPACE_ID` points the MCP tunnel setup component at a specific workspace during programmatic provisioning on Claude Platform, where tunnels are in research preview. Export it when the Workload Identity Federation rule is scoped to any workspace besides the organization's default. If it is absent, setup falls back to the default workspace. The choice has a second effect: when setup creates the tunnel itself, the new tunnel is placed in whichever workspace setup used.

```bash
export ANTHROPIC_WORKSPACE_ID=wrkspc_...
```